**What exactly does `allowedWorkspaceFolders` stop? Can shell commands still see files in other folders?**

The folders you put in `allowedWorkspaceFolders` become the allowed roots, and Claude Desktop won't start a Code session outside one of them. Where the sandbox is running, shell commands can't create or change most files beyond those roots.

Reading is a separate question. Shell commands can still read files outside the roots, unless `blockReadsOutsideWorkingDirectories` or a `Read(…)` rule hides them. The shell limits also depend on a running sandbox. Claude Code doesn't sandbox shell commands on Windows devices, and on Linux, commands run unsandboxed without the `bubblewrap` and `socat` packages, so they can change files outside the roots there.